A bookkeeping agent on Claude Opus 5 matches bank transactions to invoices through repeated tool calls. To trim costs, its author wants reasoning for the first few lookups and none for the rest of the same loop.

The Messages API setting involved is `thinking.type`, which on Claude Opus 5 takes `"disabled"` at `high` effort or lower. It should be changed between turns, never during a tool loop. The agent needs to finish its run of tool calls under one setting and switch only when the next turn starts.

The savings may be smaller than hoped, for two reasons. Changing `thinking.type` makes cached messages miss the cache. In addition, thinking blocks (the reasoning from earlier turns) that are kept in the conversation continue to be billed as input, even though Claude is no longer producing new reasoning.